**Reading `authentication_error` in Managed Agents**

`authentication_error` is the error type that Claude Managed Agents endpoints (beta) return with HTTP 401 when the API key is invalid or was not sent. It should not be confused with `permission_error`, which arrives with HTTP 403 and reports that the API key lacks permission for the operation that was attempted. The first concerns the presence and validity of the key; the second concerns what the key may do.